A property-management agent built on the Claude API can call tools that create maintenance tickets and update tenant records. Its developer wants to replay last month's requests at several reasoning depths to find a cheaper setting, and notices that each replay would open the same tickets again in the live system.

An effort sweep, which reruns sample requests at different values of `output_config.effort`, needs a side-effect gate before it starts. If replaying a request executes tools that mutate real state, the developer should first point the replay at a scratch environment or stub those tools. A sweep is never worth a production mutation.

Here that means a scratch copy of the ticket system, or stand-in tool implementations that write nothing real. If neither is possible, he should sweep only the requests that are safe to replay and state in his results that the sample was limited this way.